**A template update meets a conversation in progress**

A new prompt template version ships while saved conversations are still open. If resuming renders the system prompt or opening message afresh, the Claude API receives content that differs from what produced the earlier reasoning, and models with preserved thinking, such as Claude Haiku 5.5, drop that reasoning or fail the request. Restarts and deploys carry the same risk. A related fault appears when history is reconstructed from database or ORM objects rather than read back from the stored wire JSON. Audits group these checks as persistence and resume.